`tools: X description changed at char N` is the `prefix_diff.py` attribution line for `tool_schema_changed`, a preserved-thinking break on the Claude API. The tool's name stayed put while its description or schema text moved, so replayed `thinking` blocks no longer pass the prefix check against the earlier conversation. The usual origin is a definition assembled from templates or state, pulling in a date, a refreshed token, a live listing or a version. Freeze each definition for the length of the conversation, store it, and replay it as it was sent.